Whether a slash command shows up in `/help`, runs without errors and produces the expected output is tested by trying it in Claude Code directly. These three checks come after the file's structure and its frontmatter fields have been validated in the two earlier levels. The testing guide of the command-development skill, published by Anthropic in the plugin-dev plugin, groups them as Level 3 and calls that level manual command invocation.